A team with customer-managed encryption keys reviews which skills get used in Cowork and Claude Code, and a skill that people run daily looks nearly idle in the Claude Enterprise Analytics API. The numbers in skill usage, and the Cowork skill counts in user activity, still include the times Claude invoked the skill with no typed command. What they exclude for such an organization is every use that a person started by typing a slash command like `/skill-name`.